The phrase "quality not checked" marks latency results for a Claude project that has no eval. Without an eval, the `/claude-api latency-optimize` workflow can't tell whether a change affected the answers, so it skips its question about how much quality can drop and says instead: "No eval, so quality can't be checked. I'll label results 'quality not checked'." Changes made under that condition remain proposals and are not called wins.